The Helm deployment of MCP tunnels on Claude Platform (research preview) has cluster and network prerequisites. You need a Kubernetes cluster that you can deploy to with `helm` and `kubectl`. The cluster also needs outbound connectivity to two destinations: `api.anthropic.com` on port 443 over TCP, and the tunnel edge on port 7844 over both TCP and UDP.